**Q: My script labels every Compliance API remote session whose `slack.workspace_id` starts with `E` as "Enterprise Grid". That's a safe rule, isn't it?**

No, that rule can mislabel sessions. List remote sessions (`GET /v1/compliance/apps/sessions/remote`) does put a Slack Enterprise Grid identifier like `E0123ABCD` in `slack.workspace_id` when the conversation is recorded under the Grid and not under one of its workspaces. However, some older Slack workspaces have identifiers beginning with `E` as well, alongside the more familiar form `T0123ABCD`. A leading `E` therefore fits either a Grid or an older workspace, and the prefix alone proves neither. Your script should also handle null, which appears when no workspace or Grid is recorded for the conversation.